"Next" and "Previous" buttons are all that is missing from a shipyard's invitation tracker, which reads from the company's Claude Enterprise (claude.ai) organization over raw HTTP. The developer tried sending page numbers, as her other services expect.

Member and invite lists in the Admin API page by ID instead. A request takes `limit`, which defaults to 20 and tops out at 1,000, plus at most one of `before_id` or `after_id`. Each response supplies `first_id`, `last_id` and `has_more`.

For "Next", the tracker sends the current `last_id` as `after_id`, and for "Previous" it sends `first_id` as `before_id`, never both together:

```
GET /v1/organizations/invites?limit=50&after_id=<last_id>
```

Paging ends when `has_more` is `false`. `GET /v1/organizations/users` follows the same scheme, while group and custom-role lists use a cursor instead.